# Who is allowed to enable the Compliance API

Self-service access to the Compliance API is open to Claude Enterprise organizations and to standalone Claude Console organizations that are eligible. The role that setup requires differs by site: organization admin in the Claude Console, primary owner or organization owner in claude.ai, and parent organization owner at admin.claude.com. The table narrows this to the act of switching the API on.

| Organization | Who enables it | Where |
| --- | --- | --- |
| Claude Enterprise | Primary owner | API settings page in claude.ai |
| Claude Enterprise, parent enrolled in Centralized Management | Parent organization owner | API keys page of admin.claude.com |
| Standalone Claude Console | Organization admin | **Compliance API** toggle at `platform.claude.com/data-controls/compliance` |
| Claude Platform on AWS | Admin role | **Compliance API** toggle on the Claude Console Compliance page |

In Claude Enterprise, the action is taken once, on the parent organization, which is the top-level organization of the tenant. It then cascades to each linked workload organization, whether that organization is on claude.ai or Claude Console.

A standalone Console organization sees the toggle take effect at once. If it is on the Claude API, its next move is a new Admin API key for the Activity Feed. A Compliance Access Key is not the right credential there.

Claude Platform on AWS adds an IAM requirement and a second route. The API can also be enabled by calling Update Compliance Settings with AWS credentials. On both routes, the IAM principal must be allowed the `UpdateComplianceSettings` action on `Resource: "*"`. Reading is a separate permission: the principal that fetches the Activity Feed uses AWS credentials and needs `ListComplianceActivities`. No Compliance Access Key or Admin API key is created for this kind of organization.